`self_hosted` names the environment type in Claude Managed Agents that runs an agent's tools on the developer's own worker. Without it, Anthropic provisions a sandboxed container for each session (one run of the agent), and the tools execute there. The choice is made on the environment side, not in the agent config, and Anthropic continues to run the agent loop in either case.